**The Worklist in the single-agent-loop-kit plan**

The Worklist in `single-loop/PLAN.md`, the plan written during the audit step of Anthropic's single-agent-loop-kit, is a set of checkboxes in a fixed order. Merges (combining two subagents) come first, folds (turning a subagent into a skill, tools, or both in the main agent) come second, and as-tool changes (a subagent that keeps its own context and is called like a tool) come last. Inside each group, the highest traffic goes first. With no traffic data, the order is lowest risk first: fewest tools that change something, best eval coverage.